**Q: How do I take a workspace off a federation rule in the Claude API?**

Call Remove Federation Rule Workspace, a **DELETE** request whose path identifies both the rule and the workspace:

```
DELETE /v1/organizations/federation_rules/{federation_rule_id}/workspaces/{workspace_id}
```

Fill in `{federation_rule_id}` with the rule's ID and `{workspace_id}` with the ID of the workspace to remove. Of the 13 Federation endpoints in the beta organization reference, this is the only one that uses the DELETE method. The others use GET or POST, including the endpoints that archive issuers and rules.

Removal requires an OAuth access token with the `org:admin` scope, obtained from `ant auth login --scope org:admin` or a workload identity federation rule. An Admin API key is not accepted.